Claude Managed Agents gained two capabilities that Anthropic announced at Code w/ Claude London 2026, both on the Claude Platform. Self-hosted sandboxes, announced in public beta, let an agent operate in a sandbox that the customer controls. MCP tunnels, announced in research preview, connect agents to the customer's private Model Context Protocol (MCP) servers.